A Mac administrator at a design agency deploys a tiny device management (MDM) profile for Claude Desktop that only stops automatic updates. After an upgrade, he notices that values chosen by users or sent by the server are taking effect beside it.

Claude Desktop v18.19841.1 (2026-12-01) changed how app-behavior keys work, a group that includes `disableAutoUpdates`, `egressProxyUrl` and `disableWslSessions`. An MDM profile that sets only such keys began overriding user and server values just for the keys it names and the keys that could undo them. All other user and server values applied from the first launch of that version.

To enforce another app-behavior key, such as `egressProxyUrl`, he must set it in the profile. He should also check for leftovers: a key that the profile names with an empty or unreadable value still overrides user and server values for that key.